`configs` keys and `mcp_server_name` are validated differently in an `mcp_toolset`, the object that configures a Model Context Protocol (MCP) server's tools in the Claude Messages API's beta MCP connector. The keys of `configs` are tool names, and the API accepts one that doesn't exist on the server, because a server's tools can change. The server name gets no such leniency: it must match a server defined in `mcp_servers`. Below, `specific_tool_name` may be unknown, while `example-mcp` must be defined.

```json
{"type": "mcp_toolset", "mcp_server_name": "example-mcp", "configs": {"specific_tool_name": {"enabled": true}}}
```